A personal conversation that falls within the scope of a Claude Enterprise usage analysis contributes only to aggregate results, with no summary, no individual session and no names appearing. This is how smart reports handle such conversations. Personal conversations are one kind of restricted topic, and any session that Claude identifies as touching a restricted topic is limited to aggregate analysis and goes without a summary in a smart report.